A marketing lead at a bicycle company has a long launch checklist: lay out the pages, fill in the product content, add some movement, publish, and then watch the visitor numbers. He wonders how much of it can be handled by typing requests, and whether an assistant would gain more access than his team's account allows.

The Webflow plugin for Claude covers each item on that list. Its Claude marketplace listing says a user can design pages, manage CMS (content management system) content, add motion, analyze traffic and launch the whole site, all from a prompt. On access, the listing states the limit in the same sentence: all of this happens inside the permissions that the user's Webflow workspace already has. His existing workspace settings therefore bound what the agent can do.